Egress rules are what must stop traffic that a URL policy never sees. An allowed page may redirect, or load an image or script, and so contact a host the policy would have turned down, since the policy evaluates only the address requested by the model and not the browser's own requests. The gap exists because request interception is left out of the example driver in the Browser Toolset Quickstart of the anthropics/claude-quickstarts repository.